Printing a warning was Hana's first attempt at stopping her deployment agent from running a risky script. Her function spotted the command and logged it, but she needs it to refuse the call.

In the Claude Agent SDK for Python, a hook is a Python function that the Claude Code application invokes during the agent loop, and a `PreToolUse` hook blocks a tool call through its return value. It returns a dict whose `hookSpecificOutput` holds the event name, a `permissionDecision` of `"deny"` and a `permissionDecisionReason`. When it doesn't block the call, it returns an empty dict.

```python
async def check_bash_command(input_data, tool_use_id, context):
    command = input_data["tool_input"].get("command", "")
    if "foo.sh" in command:
        return {
            "hookSpecificOutput": {
                "hookEventName": "PreToolUse",
                "permissionDecision": "deny",
                "permissionDecisionReason": "Command contains invalid pattern: foo.sh",
            }
        }
    return {}
```

Hana registers it as `HookMatcher(matcher="Bash", hooks=[check_bash_command])` under `"PreToolUse"` in `ClaudeAgentOptions(hooks=...)`, then uses those options with `ClaudeSDKClient`.